**Protocol version 2025-11-25 and top-level output schemas**

Model Context Protocol (MCP) clients that use protocol version 2025-11-25 or earlier accept only an object at the top level of a tool's output schema, the schema that describes the tool's structured result. A tool whose natural result is a list should therefore wrap that list in an object. The `get_alerts` tool in the Ruby weather server tutorial does this, returning `{ alerts: [...] }` through the Ruby MCP SDK:

```ruby
MCP::Tool::Response.new(
  [{ type: "text", text: text }],
  structured_content: { alerts: alerts }
)
```